Kwame, a product manager, turned on his team's `deploy-kit` plugin for his claude.ai account instead of installing it from a marketplace. The plugin needs a second one, declared as `"secrets-vault@your-marketplace"` in its `dependencies` array, and he isn't sure where to get it.

Claude Code loads a plugin turned on for a claude.ai account as `<name>@synced`, here `deploy-kit@synced`, with no marketplace. For that copy, a dependency entry that names a marketplace counts as met when he has either of these:

- `secrets-vault` installed from the marketplace the entry names, and enabled.
- A claude.ai plugin named `secrets-vault`, enabled from his claude.ai account.

One is enough. If the entry also sets a `version` range, Claude Code checks it against whichever copy he has, and a claude.ai plugin stating no `version` passes. The claude.ai route counts only because `deploy-kit` also loads from claude.ai.